The Metric Scorecard is one part of the review generated by the metrics-review skill in Anthropic's Product Management plugin. It is a table meant for quick scanning, with six columns. Change is given as a plus or minus percentage, and Status takes one of three values: On track, At risk or Miss. The template reads:

```
| Metric | Current | Previous | Change | Target | Status |
|---|---|---|---|---|---|
| [Metric] | [Value] | [Value] | [+/- %] | [Target] | [On track / At risk / Miss] |
```